An 85% cut in prep time per dealer business review came from having Claude draft each brief straight from Snowflake: account teams now need about 30 minutes for a monthly review that reps once hand-assembled in 3 to 4 hours. On the support side, case volume handled is up 20%, and the freed time is spent on migrations and strategic projects. Anthropic's customer case study reports both results for Impel, the North American automotive AI company.